**We just set up an RBAC group and I'd like to check who's in it, then put a new teammate in. Where does that live in the Anthropic Python SDK?**

Membership of an RBAC (role-based access control) group is under `client.organization.rbac_groups.members`. To see who belongs, pass the group's ID to `list`:

```python
members = client.organization.rbac_groups.members.list(rbac_group_id)
```

This is `list(rbac_group_id, **params)`, which sends GET /v1/organizations/rbac_groups/{rbac_group_id}/members and returns `SyncPageCursor[RBACGroupMember]`, a cursor-paginated list of members. To add your teammate, call `client.organization.rbac_groups.members.add(rbac_group_id, **params)`. It POSTs to the same /v1/organizations/rbac_groups/{rbac_group_id}/members path and returns a single `RBACGroupMember`. Both methods take the group ID as their first argument.